**Q: First time publishing anything like this! What accounts and tools should I set up before following the quickstart to put my TypeScript MCP server in the MCP Registry?**

Three things:

- **Node.js**, since the quickstart assumes the Model Context Protocol server is written in TypeScript.
- **An npm account**, for package-based servers only. The MCP Registry holds metadata rather than artifacts, so the package goes to npm first.
- **A GitHub account**, because the quickstart uses GitHub-based authentication.

GitHub is chosen for simplicity; it is one of multiple authentication methods the MCP Registry supports. If your server is available only at a public remote endpoint, you can skip both Node.js and npm. The registry is currently in preview, so breaking changes or data resets may occur.